**Glossary: vocabulary for a first MCP tunnel on Claude Platform**

**MCP tunnel.** A connection that lets Claude call an MCP server kept private, with no process listening on a public port. On Claude Platform the feature is in research preview, and developers ask to try it at https://claude.com/form/mcp-tunnels. Claude Enterprise has its own, separate MCP tunnels documentation.

**Manual credential provisioning.** The mode used in the MCP tunnels quickstart. You get it by keeping **Set up programmatic access** switched off while creating the tunnel in the Claude Console. Paired with Docker Compose, it is the quickest route to a local test. A production rollout should follow the Deploy with Helm guide or the Deploy with Docker Compose guide.

**Tunnel stack.** A pair of containers, the proxy and cloudflared. In the quickstart's Compose file their service names are `mcp-proxy` and `cloudflared`.

**Sample server.** The third Compose service, `hello-mcp`. It runs next to the tunnel stack and is not counted as part of it. Like the other two services, it carries `restart: unless-stopped`.

**Route.** An entry under `routes` in the proxy's configuration. The quickstart defines one:

```yaml
routes:
  echo: http://hello-mcp:9000
```

The value gives the Compose service name and port of the sample server. Claude reaches that server at `https://echo.<your-tunnel-domain>/mcp`.

**CA certificate.** The certificate of a certificate authority that you control, stored as `data/ca.crt` in the quickstart. This is the file you hand to the Console, by upload or by pasting its contents, after clicking **Add certificate** on the tunnel detail page.

**Needs certificate.** A badge shown beside the tunnel's name in the Console. It disappears once the CA certificate has been added.